**Q: Replacing a key is a chore for us. After a Compliance API 401, when can I rescue the old one?**

Only when the key was disabled rather than deleted, in which case you re-enable it. The other causes of a 401 `authentication_error` that lie with the key or your saved copy call for a replacement:

- **Deleted key:** it cannot be restored.
- **Expired key:** once a Console Admin API key's expiration date has passed, create a new one.
- **Wrong stored secret:** the full secret is displayed a single time, so a bad copy can't be corrected by looking it up again.

For `API key is invalid.`, first compare what your client sends with the secret you saved. A new key is needed if the saved copy itself is wrong.